Dana runs an online shop selling handmade leather bags. She has heard that search engines can read extra hidden details about each item, and she wants those added today, even though half her listings still share the same two-line blurb.

The catalog refresh reference of the seo-ai-visibility skill, part of Anthropic's small-business plugin in the knowledge-work-plugins repository, puts that step later. The hidden details are structured data, and for store products Claude is told to add `Product` schema with `Offer`, but only once the descriptions are clean.

For Dana, the order is therefore fixed. Claude scores the whole catalog first, flags the clusters of duplicate descriptions, and rewrites the worst products, starting with the highest revenue, in batches of 20 to 25 that she approves one at a time. The `Product` and `Offer` markup follows after that copy work is done.